**Pricing: the full Claude Platform price list**

The page titled Pricing carries the complete list of prices for Claude Platform, with batch discounts and prompt caching rates included. Its URL is https://platform.claude.com/docs/en/about-claude/pricing. A single model's overview gives a summary for that model. Claude Opus 5.5, for example, lists $4 per million tokens (MTok) of input, $20 / MTok of output, and a 50% Batch API discount on both. Pricing is the reference for the full list beyond such a summary.